Planning to run an MCP tunnel in Claude Enterprise over the long term means accounting for two kinds of bounds. One is time: the tunnel's credentials stay valid only for a defined lifetime. The other is a set of ceilings, because maximums apply to MCP tunnels. An administrator who needs the actual figures for either kind looks them up under "Limits and credentials," the Claude Enterprise MCP tunnel reference devoted to both.